After moving a sports news chatbot to a recent Claude Opus model, a developer notices that questions about last night's matches sometimes get answered without the score lookup being called. His workaround so far is to ask users to type "look it up" first.

Recent Claude Opus models reach for tools more conservatively. The Claude API remedy lies in the tool's `description`, the text Claude uses to decide when a tool applies. Adding trigger conditions, meaning explicit statements of the situations that call for the tool, gives a measurable lift in should-call rate on these models. That rate reflects how often the tool is called when it ought to be.

A description that only says "Looks up match scores" should gain a trigger such as "Call this when the user asks about recent matches or results." The wording follows the pattern "Call this when the user asks about current prices or recent events".